Splitting tool outputs over several user messages breaks one formatting rule in the Claude API, and opening the message with a sentence such as "Here are the results" breaks another. A correctly formatted history gathers all `tool_result` blocks, which are the application's answers to Claude's tool calls, into one user message and lets no text come before them. These two habits are what keep Claude's multiple calls per response, known as parallel tool use, working.